# Questions about how far the MCP Inspector relies on a Server Card

A Server Card is a static JSON document that lists a remote MCP server's name, version and remotes. Since version 2.21.0 the MCP Inspector web client shows it in **Connection Info** for Streamable HTTP and SSE connections, and treats it as advisory.

**Can a card make an extension's feature appear in the Inspector?**
No. An `extensionsInfo` entry on a remote neither enables a feature nor hides one. The capabilities the server negotiates settle whether it supports the extension.

**What happens to an entry badged Untrusted?**
It stays visible for information and is never used. The badge carries its reason: "Inline catalog entry", "Remote URL has unfilled variables", "Redirected from another origin", "Card hosted on another origin" or "Card fetched over HTTP".

**A card lists several remotes. Which one is compared with my connection?**
The one whose URL equals the connected URL once its `{var}` templates are filled in. The Inspector checks that remote's transport type against the connection.

**What if none of the remotes matches?**
The absence of a match is itself reported as a difference from the live connection.

**Why do some fields say "Not compared, not reported by the server"?**
The Inspector normally sets six card fields against the server's `serverInfo`: `name`, `title`, `version`, `description`, `websiteUrl` and `icons`. A modern-era server may leave `serverInfo` out. With nothing to compare against, the Inspector lists those fields with that text and does not grade them.